A desktop bookkeeping helper reads spreadsheets on the user's laptop through a client-side bash tool. It also runs calculations through the Claude API's code execution tool, which lives in Anthropic's sandbox. Logs show sandbox commands looking for laptop files, and the developer wants to stop the mix-up.

System prompt instructions address this. They should cover four points: state isn't shared, what the sandbox is for, what local tools are for, and how results move between them.

```text
When multiple code execution environments are available, be aware that:
- Variables, files, and state do NOT persist between different execution environments
- Use the code_execution tool for general-purpose computation in Anthropic's sandboxed environment
- Use client-provided execution tools (e.g., bash) when you need access to the user's local system, files, or data
- If you need to pass results between environments, explicitly include outputs in subsequent tool calls rather than assuming shared state
```

The last line matters for the bookkeeping app: figures read locally must be included in the later sandbox call.